Sites that can be named before a Claude Managed Agents session starts should be written down in the configuration of the enabled web tool, whether that is `web_fetch` or `web_search`. The tool's setting for this is `allowed_domains`. Under `limited` networking there is a second place to fill in, on the environment side. If that list names no hosts, the web tools return no page or search result, and every host added to it also becomes reachable from the sandbox. That environment list is `allowed_hosts`.